Renée maintains an agent with two ways to pass a case upward, both described as "escalate this case". Cases meant for a manager keep landing with the investigations team.

On the Claude API, each tool has a `description`, and similar tools need descriptions that state exactly when each one applies. The Claude Cookbook's Cost Optimization example does this for two escalation tools. The description of `route_to_supervisor` reads:

```text
Send the claim up for the supervisor review or higher-authority approval the manual requires (fraud-indicator score in the 3-5 band; payment above your authority).
```

The description of `refer_to_siu`, which refers a claim to the fraud unit, reads:

```text
File the mandatory referral to the fraud unit (SIU, form SIU-REF-1) when the manual requires it: fraud-indicator score of 6 or higher, or any Section 5.2 mandatory trigger.
```

The score ranges do not overlap: 3-5 goes to a supervisor, and 6 or higher goes to SIU. Renée can write her own thresholds into each description.